**Confirming and receiving Asana webhook deliveries**

A server that is to receive Asana webhook deliveries must first pass a handshake: Asana posts to its HTTPS URL with an `X-Hook-Secret` header, and the server has to return that same header with a `200`. Once confirmed, later deliveries include an HMAC-SHA256 of the body in `X-Hook-Signature`. As the asana-api skill in Anthropic's claude-tag-plugins repository describes it, the exchange starts when a caller sends the watched object's gid as `resource`, the URL as `target` and any optional `filters`, all under `data`, to `POST /webhooks`.